**Spotting role or seat tier changes that a tenant administrator made beyond an Owner's powers**

Some changes in a Claude for Government organization are beyond what an Owner can do, for instance granting someone the Primary Owner role. When a tenant administrator makes such a change without being a Primary Owner of that organization, the Compliance API marks the audit event. The marker applies to `user.role_changed` and `user.seat_tier_changed` events, and a parser should expect it to be missing altogether when those conditions are not met. It appears as `by_tenant_admin: true`.